Once prompt spell checking is on in Claude Code, it picks the first of aspell, hunspell and ispell that it finds on `PATH`, uses that checker's own dictionary, and takes the theme's error color. Each choice can be overridden. Name a program with `checker` (`"aspell"`, `"hunspell"`, `"ispell"`, or the default `"auto"`), a dictionary with `language`, and a color with `color`, written as a terminal color name, `#rrggbb`, `rgb(r,g,b)`, `ansi256(n)` or `ansi:<name>`. These fields sit beside the Boolean `enabled` inside the `spellcheck` object in user or managed settings.

```json
{
  "spellcheck": { "enabled": true, "checker": "aspell", "color": "#ff8800" }
}
```